**Batch finished, zero errors, but a handful of results have no answer in them. What happened?**

Those are likely refusals. In a Claude API batch, a request that was declined gets the result type `succeeded`, so an error count of zero says nothing about how many requests were refused. A refusal that comes before any output also has an empty `content` array, which accounts for the missing answers.

To find them, loop over the results of type `succeeded` and inspect `stop_reason` on each one. Any result where it equals `refusal` is a declined request. Collect those requests and resend them. For benign requests, the fix is a retry on another model.